**I assumed Claude Code would block a write that makes MEMORY.md too long. Does the save fail?**

No, the write goes through. `MEMORY.md` is the index of auto memory, the notes Claude keeps for itself between sessions, and only its first 200 lines or 25KB load at session start. Each time Claude writes to that file, Claude Code compares it with both read limits afterward. When the file exceeds either one, the new content is still saved, but Claude Code returns an error that tells Claude to rewrite the index. Claude normally keeps the index concise by moving detail into separate topic files.